**The `/analyze` skill in Anthropic's Data Analyst plugin**

Anthropic's GitHub repository anthropics/knowledge-work-plugins contains a Data Analyst plugin, named `data`, which is designed primarily for Cowork, Anthropic's agentic desktop application, and also works in Claude Code. One of its skills is `/analyze`, a set of written instructions that guides Claude through answering data questions, from quick lookups to full analyses to formal reports. A user invokes it by typing the command followed by an ordinary question:

```
/analyze <natural language question>
```

The skill's description names four situations it is meant for: looking up a single metric, investigating what's driving a trend or drop, comparing segments over time, and preparing a formal data report for stakeholders.

Those situations differ greatly in size, so the skill has Claude place each question at one of three complexity levels. A *quick answer* covers a single metric, a simple filter or a factual lookup, as in "How many users signed up last week?" A *full analysis* involves multi-dimensional exploration, trend analysis or comparison, as in "What's driving the drop in conversion rate?" A *formal report* is a comprehensive investigation with methodology, caveats and recommendations, as in "Prepare a quarterly business review of our subscription metrics".

Sorting the question by level belongs to the first of six workflow steps that the skill lays out. In order, they are to understand the question, gather data, analyze, validate before presenting, present findings, and visualize where helpful. The complexity level chosen at the start returns in the fifth step, where the skill gives a separate presentation format for each of the three levels.